# Self-test: SDK schema handling for Claude structured outputs

Structured outputs accept a JSON schema written in a supported subset of JSON Schema, and Claude SDK helpers prepare that schema. Try each question before reading its answer.

**1. A string field declares `maxLength`, and the helper is one of the majority that transform schemas. What does Claude see?**
The field arrives without `maxLength`. The helper drops the unsupported constraint and adds it to the field's description, just as `minimum: 100` on an integer becomes a plain integer with `{minimum: 100}` in the description. `maximum` and `minLength` get the same treatment.

**2. Name two edits such a helper makes apart from moving constraints.**
It sets `additionalProperties: false` on all objects, and it filters string formats so that only supported ones remain.

**3. A response contains 40 for a field originally declared with `minimum: 100`. Who catches it?**
The helper does, inside your code, provided it validates responses. Its last step compares the response with the original schema and every constraint in it. A helper that doesn't validate responses performs no such step, and the schema Claude received was the simplified one.

**4. Would the Claude Java SDK give the same answer to question 1?**
No. The Java SDK never transforms schemas. An unsupported constraint is rejected by its local schema validation.

**5. Which Fable and Mythos model IDs support structured outputs?**
Three Fable models qualify: `claude-fable-5`, `claude-fable-5-1` and `claude-fable-5-2`. Four Mythos models do as well: `claude-mythos-preview`, `claude-mythos-5`, `claude-mythos-5-1` and `claude-mythos-5-2`.